**The 680px overlay width in Canopy**

A width of 680px appears twice in one overlay design: it is the width of slide panels and the maximum width of a medium modal, between the 500px small and 900px large sizes. Panels enter from the right in 250ms with ease-out and close in 200ms with ease-in. Modals fade in and scale from 0.95 in 200ms, over a backdrop of rgba(0, 0, 0, 0.5), using 24px of padding and 12px corners. The design belongs to Canopy, the JIRA-like app specified in `prompts/canopy/BUILD_PLAN.md` of Anthropic's archived re:Invent 2025 demo repository, `riv2025-long-horizon-coding-agent-demo`.